**Does Anthropic have just one help site for API developers, or are there more places to look?**

I'm new to building with the Claude API and assumed all help lived in a single spot.

Anthropic currently maintains three main resources for support and assistance for Claude API users, so help is not confined to one place. Apart from looking things up yourself, you can also reach Anthropic's Support team directly. One route is the message icon in the bottom right of the Claude Help Center. The other is inside your Claude Console account: click your initials in the lower left corner, then choose "Get help."